**Token endpoint** is the field that gives the address of an authorization server's token endpoint when you connect that server for Claude Tag federated agent access. It takes a full HTTPS URL of at most 256 characters (current behavior, may change). A path is optional. The URL can't include a port, query, fragment, user name, password, spaces, or special characters. Its host must follow the same rules as a gateway address, and a trailing slash is dropped. `https://auth.example.com/oauth2/token` has the expected shape.